**Seeing and fixing what Claude remembers about a project**

*I'm new to Claude Desktop on third-party (3P). Claude seems to have saved something wrong about my project. Where can I look at its notes, and can I correct them in the same place?*

Reviewing and editing happen in two different places. To review a project's memory files, open the project's page and click the **Memory** row. Click a file to read it. If you want its location on your device, right-click the file and select **Copy path**.

To edit or delete a project's notes, open **Claude’s memory** in **Settings**. Where your configuration turns on the Claude tab, go to **Settings > Your Claude** and click **Open** next to **Claude’s memory**. That page lists a project's notes under the project's name.